Diego writes an integration test for a tool that summarizes support tickets in bulk with Claude. The test submits a small batch, asks for it to be stopped, and asserts that at least one request was canceled. It fails now and then with a count of zero, although the cancel call succeeded.

The assertion is the problem. With the Claude Message Batches API, canceling a Message Batch through `POST /v1/messages/batches/{message_batch_id}/cancel` does not guarantee that any request ends up canceled. If the requests were non-interruptible, the system may complete them, and the cancellation can produce no canceled requests at all.

Diego should let the test accept a value of zero for `canceled` in the batch's `request_counts`. When the outcome of a particular ticket matters, his code should read that request's individual result within the batch.